"Bundles that the API can't change" is a category within Claude Tag. A Bundle is a named set of access, with optional instructions, that Claude uses in Slack channels or workspaces. For Bundles in this category, the Claude Tag API (beta, Claude Enterprise organizations only) can't edit the contents, so those edits are made in claude.ai. The Claude Tag Bundle rules and limits reference covers the Bundles that can't be changed.